Vaults hold credentials in Claude Managed Agents. A vault can be created, and it can be archived. The credentials inside it can be added and rotated, and OAuth refresh is covered as well. Create and archive act on the vault, while add and rotate act on a credential. Vaults are one of the four core pieces of the product, together with agents, sessions and environments.